An agent running in a self-hosted sandbox on Claude Managed Agents sees its memory directory as a downloaded copy, not as a live mount of the memory store (the beta resource that holds text documents across sessions). The copy is in place before any of the agent's tools execute, and it stays in sync with the store afterward. Both jobs belong to the developer's environment worker. This setup is unavailable on Claude Platform on AWS and on Claude Models on Google Cloud (Anthropic managed), where self-hosted sessions lack memory store support.